**Once our Claude API endpoint hits the latency number we agreed on, does `/claude-api latency-optimize` keep squeezing, or stop?**

You decide. Give it a target like "p90 under 10 s", where p90 is the 90th-percentile wait, and it takes the metric and percentile from your words. It first checks that the timing data can show that percentile, since a percentile needs enough tasks behind it. Then it starts with the changes that move that number. For each result it says plainly whether the target is met. When one meets it, going further is your call. Meeting the target on time alone isn't a win: the project's eval must also show that quality held on this workload.